The infrastructure README of anthropics/riv2025-long-horizon-coding-agent-demo, an archived demo repository, gives four checks for when `cdk deploy` fails. They are to check the CDK bootstrap, verify the AWS credentials, confirm that the CDK version is 2.115.0 or later, and clear the CDK cache before synthesizing the stack again.

```bash
cdk bootstrap
aws sts get-caller-identity
cdk --version  # Should be 2.115.0+
rm -rf cdk.out
cdk synth
```